**Controlling the encryption of stored data with your own key**

A developer runs a recipe-planning assistant on Claude Platform. She wants a key from her own cloud account to sit in the encryption path for what Anthropic stores, and she has sketched a proxy that would push every file through her key service.

Customer-managed encryption keys (CMEK) give her that control without the proxy. CMEK uses envelope encryption, which has two layers. Anthropic encrypts the stored data with data keys. Her key then encrypts those data keys, a step called wrapping.

Whenever Anthropic needs to write or read data, it asks her key management service (KMS) to wrap or unwrap a data key. She creates the key in AWS KMS, Google Cloud KMS, or Azure Key Vault. The key operates only on data keys, while the data keys do the work of encrypting and decrypting the stored content.